**Getting a repository that contains a Mac app in Claude Science**

Have Claude fetch everything in the repository except the Mac app. That is the way forward when copying a repository onto your Mac in Claude Science (beta) halts at the app with `Operation not permitted`. The halt comes from the sandbox used with remote control and **Run directly on this Mac**: it protects the Mac by blocking certain file names that Mac apps use, and `git clone` stops when it reaches the app.